**Worked example: "max API fit" for a 3840x2160 screenshot**

Anthropic's May 13, 2026 guide to Claude computer use describes "max API fit": computing, for each image, the largest resolution that fits the API's limits while keeping the native aspect ratio. Its example code is:

```python
import math

# 1568 for 4.6 family, 2576 for Opus 4.7
MAX_LONG_EDGE = 1568

# 1.15MP for 4.6 family, 3.75MP for Opus 4.7
MAX_PIXELS = 1_150_000

def compute_max_api_fit(native_w, native_h):
    """Compute the largest resolution that fits API limits
    while preserving aspect ratio."""
    aspect = native_w / native_h

    # Compute max dimensions from pixel budget
    h_from_pixels = math.sqrt(MAX_PIXELS / aspect)
    w_from_pixels = h_from_pixels * aspect

    # Apply long edge constraint
    if native_w >= native_h:
        w = min(w_from_pixels, MAX_LONG_EDGE)
        h = w / aspect
    else:
        h = min(h_from_pixels, MAX_LONG_EDGE)
        w = h * aspect

    # Never upscale beyond native
    w = min(w, native_w)
    h = min(h, native_h)

    return int(w), int(h)
```

Take `native_w` = 3840 and `native_h` = 2160, an aspect ratio of 16:9.

With the Claude 4.6 family constants shown, `h_from_pixels` is about 804.3 and `w_from_pixels` about 1429.8. That width is under 1568, so the pixel budget is the binding limit and the function returns (1429, 804).

Claude Opus 4.7 accepts larger images, up to a 2576-pixel long edge and 3.75 megapixels, beyond either of which the API downscales internally. With those two values, `h_from_pixels` is about 1452.4 and `w_from_pixels` about 2582. The long edge now binds, so the width is capped at 2576 and the height becomes 1449.

Anthropic describes the approach as slightly more complex than a fixed size and its accuracy improvement over 1280x720 as modest. In return, it uses the full pixel budget for each image and avoids distortion of the kind that comes from forcing a 16:9 source into a 4:3 display resolution.